Allowing `Bash` and `Read` while denying `WebFetch` takes two lists in the inline settings example that the `anthropics/claude-code-base-action` README gives for running Claude Code in a GitHub Actions step. Permitted tools go in an `allow` array and refused tools in a `deny` array. Both arrays sit under a single key of the JSON passed through the Claude Code Base Action's `settings` input, and that key is `permissions`:

```json
"permissions": {
  "allow": ["Bash", "Read"],
  "deny": ["WebFetch"]
}
```